A game studio's Claude Console has filled with entries called "test2" and "new-one", a former teammate still has access, and last month's bill surprised everyone. The technical director wants a cleaner setup for the dialogue generator and internal tools.

These entries are workspaces, which divide a Claude Platform organization's API usage by project, environment or team. Five recommended practices apply:

1. Decide the structure before creating anything, weighing billing, access control and usage tracking.
2. Choose names that reveal purpose, such as "Production - Customer Chatbot" or "Dev - Internal Tools".
3. Configure spend and rate limits, which prevent unexpected costs and share resources fairly.
4. Review each workspace's membership periodically so that only appropriate people keep access.
5. Watch consumption for each workspace with the Usage and Cost Analytics API.

For the studio, the third step addresses the surprise bill and the fourth catches the former teammate.